**Why won't my Claude Doc download as a plain file?**

*Question:* I assumed a Claude Doc would come out of the Compliance API as one text file, so I called the content endpoint with no options. It refused. What did I miss?

*Answer:* A Claude Doc, meaning an Artifact whose `artifact_type` is `claude_docs`, downloads only when the request sets `multi_file_format=zip`. Without it, `GET /v1/compliance/apps/code/artifacts/{artifact_id}/content` answers `422` with `multi_file_unavailable`.

With the parameter set, you receive a ZIP archive of Word files, one per text tab, in tab order. They are named `NN-<tab id>.docx`, with `NN` counting from `01`. A Doc with a single text tab still arrives zipped, as one file called `01-document.docx`. This archive contains no `files.json` index. An export over 16 MiB fails with `422` and `document_too_large`.